**Q: Scripting `claude -p` on Fable. It'll stop and ask before spending usage credits, right?**

It won't. In non-interactive mode with the `-p` flag, Claude Code never asks for Fable usage-credits consent. A Fable request that would bill to usage credits is billed without a prompt. The same holds in an Agent SDK application that doesn't show the prompt.

Whether Fable bills to usage credits instead of your plan's included limits depends on your plan and seat tier. Before automating, open an interactive Claude Code session, run `/model`, and look for "Requires usage credits" on the Fable row. If the label is there, expect your scripted Fable requests to be charged to credits with no confirmation step.